`list` and `download` on `client.beta.user_profiles.eligibility_lists` are the two Anthropic Python SDK calls that retrieve the zero data retention (ZDR) eligibility list on the Claude API. `list` finds the newest version for the `efs_edc_20261119` policy, and `download` fetches the file for that version's `id`. Each needs the `platform-efs-attestation-2026-11-05` beta, which the SDK and the CLI send automatically.

```python
client = anthropic.Anthropic()

page = client.beta.user_profiles.eligibility_lists.list(
    policy="efs_edc_20261119",
    limit=1,
)

for version in page.data:
    file = client.beta.user_profiles.eligibility_lists.download(version.id)
    file.write_to_file("eligibility_list.csv")
```